**`/deadlines --close`**

`--close` ends tracking of a deadline without completing it. It is a mode of the `/deadlines` skill in the legal-clinic plugin, found in the GitHub repository anthropics/claude-for-legal, and is meant for deadlines that no longer apply. The skill's examples are a case that settled, a motion that was withdrawn, and a client who dropped the matter. Closing requires a `notes:` entry that explains why.

```
/deadlines --close [id]
```